To read your memory exactly as Claude sees it, for instance before exporting it, use the settings path that matches your layout. For the small number of Team and Enterprise organizations on the legacy memory experience, the updated layout's path is **Settings > Your Claude**, then "Manage" beside **Your memory**. Anyone on the legacy experience with the older layout opens **Settings > Capabilities** and clicks "View and manage memory".